An Access Transparency event dated Monday only appeared on the Activity Feed on Wednesday, and a developer at a dog-walking marketplace wonders whether her daily verification job skipped it. `axt-verify run`, Anthropic's verifier for Claude Platform's transparency log (beta), is built to catch such stragglers.

After it checks the signed checkpoint, it pages through Access Transparency events starting 7 days, by `created_at`, before the newest event the previous run read. For each event it rebuilds the leaves (the entries as committed in the log) and verifies an inclusion proof against them. The 7-day overlap is longer than the feed's 2-business-day delivery time, so events listed late or out of order fall inside a later run's window. `--overlap` changes the duration.

The window also sets a limit: `run` re-checks recently served events only, not the organization's whole history.